**Q: Before I add more logging to the Chat SDK × Claude Managed Agents quickstart: as shipped, the server log doesn't record what people type or what the agent answers, does it?**

It doesn't. The server log of this quickstart, the browser research analyst in anthropics/claude-quickstarts, carries event types, tool names and session IDs, and never message content.

The quickstart's production notes give two pieces of advice for anyone extending it. Keep message content out of any logging you add, so the log stays limited to that kind of operational detail. Also give the log sink, the place where the logs end up, a retention policy.